**Aren't design systems off until I opt in?**

*Design and Slides were off by default when I set up Claude Desktop on third-party (3P), so I assumed design systems work the same way. I never set any key for them. They're off, right?*

No, the default runs the other way. Design systems, the brand and style templates that Claude follows when it creates designs and slides, are on while `artifactsDesignSystemsEnabled` is unset. Leaving the key out of your configuration doesn't disable them. To turn them off, set the key to `false` explicitly:

```json
{
  "artifactsDesignSystemsEnabled": false
}
```

The key needs Claude Desktop 19.9903.0 or later. Setting it leaves Design and Slides themselves on.